Keeping your own record of what a previous AI service remembered about you is possible while you prepare a memory import into Claude. Alongside the prompt that makes the service list its stored memories, ask it to produce the memory as a Markdown file that you can save. This option depends on the other service, since it works only when that service supports generating files.